Accurate statements alone were not enough to pass when the central point went missing. Asked about the advantage of prompting, one generated answer described operational benefits such as speed and resource efficiency but never mentioned adapting a model to new domains with domain-specific context. The grader acknowledged that the response wasn't wrong in what it said and still marked it incorrect. That grader was the Claude 3.5 Sonnet judge, comparing generated answers with reference answers in the recorded end-to-end evaluation of the July 2, 2024 Claude Cookbook guide on retrieval augmented generation (RAG).